**Glossary: audit terms for Claude Managed Agents memory stores**

These entries apply to memory stores, the public beta feature (header `agent-memory-2026-07-22`) that lets small text documents persist across agent sessions. Code is for the Python SDK, which adds the header by itself.

**Memory.** A memory is one text file inside a store. It has a `path` and an ID that begins with `mem_`.

**Memory version.** This is an immutable snapshot whose ID begins with `memver_`. One is written for each mutation of a memory, and the snapshots keep accumulating for as long as the parent memory lives. They support auditing and rollback.

**`operation`.** The field says which kind of mutation produced a version. Calling `memories.create` at a new path gives `"created"`. Calling `memories.update` gives `"modified"`, whether it changes `content`, `path` or both, so a rename counts as a modification. Calling `memories.delete` gives `"deleted"`.

**`created_by`.** An actor object recorded on each version identifies who made the change. Its `type` takes three possible values: `session_actor`, `api_actor` and `user_actor`.

**`redacted_at` and `redacted_by`.** Redaction scrubs the content from a historical version. These two fields appear on a version after it has been redacted, and they record when that happened and who did it.

**Version retrieval.** Fetching one snapshot requires its version ID and the ID of the store, and the text is then available as `content`:

```python
version = client.beta.memory_stores.memory_versions.retrieve(
    version_id, memory_store_id=store.id
)
print(version.content)
```

**`ant beta:memory-stores`.** The `ant` CLI groups its memory store commands under this name, which gives developers a way to manage stores from a terminal instead of from SDK code.